`code_execution_20250825` is the tool type that replaces the legacy `code_execution_20250522` when upgrading the code execution tool, Claude's sandboxed environment for running code through the Claude API. The upgrade consists of editing the tool type in API requests, and a later version string such as `code_execution_20260521` is also a valid target. The change looks like this:

```diff
- "type": "code_execution_20250522"
+ "type": "code_execution_20250825"
```